Requests that arrive at your server in self-hosted Claude Managed Agents may come from an application, from the `ant` CLI, or from the admin CLI (`cma-server-admin`). All three authenticate with the same type of credential, and it originates in your own deployment: setup generates it. Its name is the server API key. It is distinct from the inference credential, which the server holds for its model calls to the inference provider.